Three colleagues try adding their company's wiki connector in Claude, expecting a quick sign-up prompt. None of them gets one, whether they start from the listing or from a suggestion in a chat.

What they expect is the **Continue with Claude** dialog box, part of the beta feature signing in with Claude. Those two starting points are indeed where it appears. However, the dialog box stays off for a listing until the developer asks Anthropic to turn it on, so that request is the first thing to check. Even after it is on, some people never see it. Members of Claude Enterprise organizations and people on the Claude mobile apps are two such groups. A colleague who retests from a Claude mobile app, or as a Claude Enterprise member, will still find no dialog box.